**Annotated listing: one base64 PDF request to Claude, line by line (Python SDK)**

This program asks `claude-opus-5-6` about a lease stored on disk. The numbered comments match the notes below.

```python
import base64
import anthropic

with open("lease.pdf", "rb") as f:  # (1)
    pdf_data = base64.standard_b64encode(f.read()).decode("utf-8")  # (2)

client = anthropic.Anthropic()
message = client.messages.create(
    model="claude-opus-5-6",
    max_tokens=1024,
    messages=[
        {
            "role": "user",
            "content": [
                {
                    "type": "document",  # (3)
                    "source": {  # (4)
                        "type": "base64",
                        "media_type": "application/pdf",
                        "data": pdf_data,
                    },
                },
                {"type": "text", "text": "When does the lease end?"},  # (5)
            ],
        }
    ],
)
print(message.content)
```

1. The mode `"rb"` opens the file for binary reading, so `f.read()` yields the PDF's raw bytes. For a file fetched over the network, `httpx2.get(pdf_url, follow_redirects=True).content` can supply the bytes instead.
2. `base64.standard_b64encode(...)` encodes those bytes, and `.decode("utf-8")` turns the result into the string that the request carries.
3. A `document` content block is how the Messages API accepts a PDF. It sits in the `content` list of the user message.
4. The `source` object says where the PDF comes from. The base64 kind takes three fields: `type`, `media_type` and `data`. A file uploaded with the Files API needs only two, `"type": "file"` and `"file_id"`.
5. The question is a `text` block in the same message, and it follows the document. Placing PDFs ahead of text is a recommended practice for best results.

The file must be a standard PDF without a password or encryption. The encoded data travels inside the request, and the request size limit covers the whole payload: 128 MB on the first-party Claude API, with other values possible on other platforms.